**Holdings, portfolios, scenarios, third parties and roles from Claude**

Holdings and portfolios are named in three tools that Claude can use on live treasury data: `query_holdings`, `query_holding_activities` and `query_portfolios`. Scenarios have `query_scenarios`. Entities, external accounts and third parties correspond to `query_entities`, `query_external_accounts` and `query_third_parties`, while roles have `query_roles`. All eight tools are part of the Atlar connector in the Claude marketplace, built for the Atlar treasury platform for finance teams.